Marta maintains the quoting workflow at a job shop. She wants to know exactly what passes from the step that reads a customer's request to the step that prices it, and she cannot find that definition inside either skill.

In the claude-for-manufacturing plugin, in the GitHub repository anthropics/claude-plugins-official, the definition is a handoff contract called the intake form. It lives at `plugins/claude-for-manufacturing/shared/contracts/intake-form.md` and is at contract version 7. The `customer-inquiry-intake` skill emits it and the `quote-build` skill consumes it, in chain 1, RFQ to quote. An RFQ is a customer's request for a quote.

The plugin keeps each contract as its own file, separate from both skills. Its stated reason is that a contract owned by its producer drifts toward whatever the producer found convenient, and the consumer discovers this in production.